**I'm new to the Deal Desk workshop in anthropics/cwc-workshops and curious what its deal memories look like. Am I right that the Keswick Drives one says a good enough price can make up for leaning heavily on one customer?**

It says the opposite. In the Deal Desk sample for Claude Managed Agents, the entry on the fictitious Keswick Drives is a short note with an outcome, a "Why" and a "Lesson". The outcome is "Passed at IC". The reason given is that 38% of revenue came from one automotive customer whose contract was up for renewal in 11 months, and management couldn't explain the renewal probability beyond "we think it's fine." The lesson reads:

```
Lesson: customer concentration >30% with near-term renewal = automatic HOLD
until renewal clears, regardless of multiple.
```

The rule needs both conditions: concentration above 30% and a near-term renewal. When both apply, the HOLD lasts until the renewal clears, whatever the multiple.